**Credentials the agent's tools must not touch on Google Cloud**

Agent tool calls run on the infrastructure where your self-hosted worker operates, so the worker's Google Cloud credentials have to be kept away from them. This applies to Claude Managed Agents (beta) on Claude Models on Google Cloud (Anthropic managed), where you write the worker yourself in place of a prebuilt one and have it call the Environments Work endpoints directly. The identity behind those credentials gets all worker permissions from one project-level grant, `roles/claude.user`.